The Claude Tag API's two budgets belong to the organization, not to a key, and each one allows a burst before refilling at a steady rate.

| Budget | Covers | Burst | Refill |
| --- | --- | --- | --- |
| Reads | Every `GET` | 120 | 2 per second |
| Changes | Every `POST` and `DELETE` | 60 | 1 per second |

All of the organization's keys draw on both budgets, which are separate from its other Admin API limits. The API is in beta and restricted to Claude Enterprise organizations.